Nothing in a community theater's costume archive is on the web. The care notes sit in a local inventory program under tag numbers, and the developer has started inventing fake web addresses so that Claude has something to credit in its answers.

Fake addresses aren't needed. In a `search_result` content block on the Claude Messages API, the required `source` field takes any stable string. A URL works, and so does an internal identifier such as `kb://article-1234`. The tag number can serve as that identifier, provided it stays stable. The required `title` should be a descriptive name for the result. With citations enabled, each citation carries both values, so the app gets back its own identifier plus a readable label.

```json
{
  "type": "search_result",
  "source": "kb://costume-0412",
  "title": "Velvet Cloak Care Notes",
  "content": [{ "type": "text", "text": "Steam lightly and store on a wide hanger." }],
  "citations": { "enabled": true }
}
```